**Page now or wait until morning**

An error rate above 2% for longer than 5 minutes, outside a known deploy window, would page the on-call engineer under an example rule from Anthropic CI engineer Sachin Malhotra; otherwise the event is written to `lessons.md`, the team's log of lessons learned. Rules like this let the Claude Tag on-call agent, which watches every relevant alert in each alert channel, sort what needs a page from what can wait until morning. As described in August 2026, the criteria live in the root `oncall.md` file.